Parents type a single line, such as "a dragon who is scared of soup," and a bedtime-story app returns several pages written through the Claude API. At dusk the app gets throttled even though its prompts are tiny, and the developer has been logging only the number of calls.

Long replies draw on the output token rate limit, which has its own response headers:

| Header | Meaning |
| --- | --- |
| `anthropic-ratelimit-output-tokens-limit` | Most output tokens allowed within any rate limit period |
| `anthropic-ratelimit-output-tokens-remaining` | Output tokens left before rate limiting, rounded to the nearest thousand |
| `anthropic-ratelimit-output-tokens-reset` | RFC 3339 time when the output token limit is fully replenished |

Logging these alongside each story shows whether output is what runs low in the evening. If it is, the app can hold new stories briefly as the remaining figure nears zero, allowing for the rounding.